**Q: Roles for a specific connector, Go SDK. Which call?**

Use `client.Beta.Organization.Connectors.RBACRoles.List` in the Anthropic Go SDK (anthropic-sdk-go). It is a beta method that lists the RBAC (role-based access control) roles for one connector in your organization. It takes a context, the connector's ID as a string, and a params value:

```go
var params anthropic.BetaOrganizationConnectorRBACRoleListParams
page, err := client.Beta.Organization.Connectors.RBACRoles.List(ctx, connectorID, params)
```

The SDK sends GET /v1/organizations/connectors/{connector_id}/rbac_roles, with `connectorID` filling the path parameter. The result is a `*pagination.PageCursor[anthropic.BetaConnectorRBACRole]` plus an `error`, so each item on the page is an `anthropic.BetaConnectorRBACRole`. Because the method is scoped to a single connector, covering several connectors means making one call per connector ID.